Each time the code that assembles a Claude API prompt changes, proof that caching still works has to come from usage data, since reviewing the code is not enough. Poor results call for a hunt for whatever is breaking the cache, unless the input is mostly unique per request (never cacheable) or concurrent batches caused the misses; neither case can be fixed. On a warmed-up loop, healthy means `cache_read_input_tokens` well above `input_tokens` and `cache_creation_input_tokens` near one turn's size.